**Two questions that pick a Bedrock credential**

Do the end users already work with AWS, and must CloudTrail identify each user individually? An administrator deploying Claude Desktop on 3P with Amazon Bedrock answers these first. The answers lead to one of the supported approaches: bearer token (`inferenceBedrockBearerToken`), in-app AWS sign-in (`inferenceBedrockSso*`), named profile (`inferenceBedrockProfile`) or identity provider sign-in (`inferenceIdpOidc`). An organization that already operates an LLM gateway picks the gateway provider in place of Amazon Bedrock.